**Long Session's "budget" and "handoff" compared**

The Long Session plugin on the Claude marketplace includes two components called "budget" and "handoff". Both relate to size, but they deal with different things: one looks at files, and the other responds to a context that has grown large.

*What each one works on.* According to the plugin's listing, "budget" examines CLAUDE.md, rules, skills and other configured files. "Handoff" works on a handoff document, which is a record that allows a new Claude Code session to carry on with the current work without the current conversation.

*What each one does.* "Budget" compares each file with its size budget, and for any file that is over, it suggests how to trim it. "Handoff" either writes the handoff document or updates it.

*When each one fits.* A person who wants to know whether CLAUDE.md or a skill file has outgrown its budget would turn to "budget". For "handoff", the listing names occasions for use: when the long-session hook says context is large, and before a plan is executed. The plugin also prompts for a handoff itself. It tells Claude to write one when the context crosses a token threshold, doing so a single time in each 50k band, and it gives the same instruction ahead of running a plan whose approval came late.

*How the plugin runs.* The listing states that Long Session is local Python and that it uses no network.